**Q: If an elicitation shows up while an MCP task is running, how does anyone know which task it belongs to?**

SEP-1686 (Tasks), the Model Context Protocol proposal created 2025-10-20, links such messages with the `modelcontextprotocol.io/related-task` metadata key. Requests, responses and notifications associated with a task MUST include this key in `_meta`, holding the task's ID:

```json
{
  "modelcontextprotocol.io/related-task": {
    "taskId": "786512e2-9e0d-44bd-8f29-789f320fe840"
  }
}
```

The association works the same way regardless of the underlying request type, so an elicitation raised during a task is tagged consistently whether the task wraps a tool call or another kind of request. SEP-1686 is a historical record of the experimental tasks feature in the `2025-11-25` specification, and protocol changes made after it was finalized are not reflected in it.